**Q: My Claude Code mod calls a method that a different mod provides, and I got a rejection ending in "did not answer within" plus a number of milliseconds. What does that mean?**

The call timed out. When another mod adds a method in its `engine.create` hook and your mod calls it, the call has a timeout of at least 10 seconds. A call that times out rejects with a reason that ends `did not answer within <n>ms`, where `<n>` is the limit.

Read `<n>` in the message to see which limit applied, since 10 seconds is the minimum and not a fixed value. Async generator methods are the exception: this timeout doesn't cover them. Handle the rejection in your mod if the method you call can be slow.